**Q: Claude Tag is a bit too talkative in our Slack channel. I'm not an admin, so do I need to file a ticket with IT to get it to calm down?**

Usually not. There are three ways to change how much Claude Tag speaks up:

- Anyone in the channel can tell Claude Tag there.
- A channel member who is in your Claude organization can change `How Claude participates` on the channel's Configure page.
- An Owner or, on Enterprise, a Claude Tag admin can change it on the channel's page in Organization settings.

Whichever route you take, the change applies to everyone's threads in that channel, not only yours. The exception is `Channel member edits` set to `Block`, which closes the first two routes to ordinary members.